**Does Anthropic check directory plugins only when they're first listed?**

*I'm deciding whether our Claude Team organization should keep the directory as a place members get plugins from. My worry is that later updates slip through unchecked.*

The checks aren't limited to the first listing. The directory is where plugins get a public listing, and Anthropic checks plugins listed there with automated validation and a security scan on every version. A new version of a listed plugin goes through those checks as well. That's the review process to weigh when a Claude Team or Enterprise organization decides whether to keep the directory as one of its plugin sources.